**Q: Planning ahead: our organization has Legacy ZDR and we want a new iOS app on Claude Opus 5.6 through App Attest. What will trip us up?**

Expect a 400 error until you change a workspace setting. Under legacy zero data retention (Legacy ZDR), an App Attest app's requests to Covered Models fail that way. Covered Models, such as Claude Opus 5.6 and Claude Fable 5.2, require 30-day data retention. The error occurs even if your Developer API keys can call those same models with Legacy ZDR, so a successful test with a key doesn't show that the app will work.

To let the app's requests through, enable 30-day retention for the app's workspace. That setting also covers requests made with the workspace's Developer API keys.